**What the OpenTelemetry collector misses about Claude Code hooks**

An organization's OpenTelemetry collector shows only the Claude Code sessions that send telemetry. A session that sends nothing leaves no record, and sessions from a signed-out developer fall in that group. Those signed-out sessions also run without the hooks delivered from the Enterprise Admin Console, even when the same computer is listed in the collector as having the hook. Admins should compare the computers in the collector with the organization's own list of computers.